**`com.apple.trustd.agent` in the Claude Code sandbox settings**

Adding `com.apple.trustd.agent` to `sandbox.network.allowMachLookup` became the preferred Claude Code sandbox configuration on January 5, 2027, when version 2.1.359 shipped. It takes over from `sandbox.enableWeakerNetworkIsolation`, which that version marked as deprecated. Two uses of the older setting were reported as still working at the time, namely `true` and a managed `false`.